A head of engineering hears that an AI tool worked alone for hours and asks two follow-up questions: was the output correct, and what made management commit? Anthropic's case study on Rakuten answers both. When Claude Code spent seven hours implementing an activation vector extraction method in vLLM, an open-source library, for Rakuten, the result reached 99.9% numerical accuracy compared to the reference method. The case study says this reinforced that Claude Code could handle Rakuten's advanced engineering challenges. Accuracy was only part of the decision. Rakuten's leadership was convinced that Claude Code could transform its development process by that result combined with Anthropic's commitment to responsible AI, which aligned with Rakuten's own values.